Over 50,000 queries per day, covering research, analysis, and artifact generation, is the usage figure that Anthropic's customer Q&A reports for the finance-focused AI platform Rogo. The Q&A attributes that daily volume to a user base of 35,000+ financial professionals, drawn from three kinds of institutions: major banks, investment firms, and advisory practices.